**Writing tests for our tool router. Is a case where a code-only tool gets called directly even worth covering? It seems impossible.**

Cover it, because it can happen. In programmatic tool calling on the Claude API (code execution tool `code_execution_20260120` or later), `allowed_callers` controls how a tool is presented to Claude and is validated against `tool_choice`. Supported models such as `claude-opus-5-6` are strongly guided to respect it, yet the API doesn't hard-block direct calls. Your client should handle a direct `tool_use` for every tool it defines, including ones marked `["code_execution_20260120"]`. A fixture for the test:

```json
{
  "type": "tool_use",
  "id": "toolu_abc123",
  "name": "query_database",
  "input": { "sql": "<sql>" },
  "caller": { "type": "direct" }
}
```

For the same reason, never treat `allowed_callers` as a security boundary.